`data/tls.key` is the TLS key file read by the proxy in an MCP tunnel stack on Claude Platform (research preview). The proxy container runs non-root, and with the file at mode `0600` the proxy exits with `open /data/tls.key: permission denied`. Changing the file's mode to `644` clears the error:

```bash
chmod 644 data/tls.key
```